All the human-written expected answers for an eval can live in a single file, with each case getting its own record. That record stores three things: an id for the case, a category, and the answer expected for every field. Claude Academy's example eval for the fictional consultancy Meridian sorts its cases into `typical`, `multi_project` and `missing_risk`, and names the file `golden.json`.